`skills/rest-api/references/phone.md` is the Zoom Phone API reference in the Zoom plugin, a Claude plugin kept at `partner-built/zoom-plugin` in Anthropic's knowledge-work-plugins GitHub repository. The file is an endpoint inventory that mirrors Zoom's official API Hub OpenAPI document, and it gives `https://api.zoom.us/v2` as the base URL. Endpoints are grouped by tag, each with a count of operations. The tags include Phone Devices (11 operations), Phone Numbers (8), Phone Plans (2), Phone Roles (11), Private Directory (4), Provider Exchange (5) and Provision Templates (5).